After payroll transfers, invoice drafting and questions about transactions, the AI agents in Qonto's banking and bookkeeping app were set to take on one of the tasks that customers find most painful. According to Anthropic's customer story about Qonto, whose agents run their most complex work on Claude, that task was banking reconciliation. It was listed as next on the roadmap at the time the story was written.